**Q: What goes in the small computer tool schema, and what does it turn into?**

The Claude Academy course "Claude with Amazon Bedrock" shows this in its computer use lesson, which is written for the `computer_20250124` version of the tool. There, the minimal schema that the developer sends includes the display size. It then expands automatically into a long schema with four properties: `"action"`, `"coordinate"`, `"duration"` and `"text"`. A tool schema is the description of a tool that accompanies your message to Claude, and for computer use you supply only the short form. Keep the version in mind, since these details describe `computer_20250124` as taught in that lesson.